A compliance report from a registered agent such as CT Corp or National Registered Agents can be used to refresh the entity tracker, whether it arrives in PDF, CSV or Excel form. Claude is told to pull four things per entity: filing type with due date, last filed date where the report gives one, good standing status and its confirmation date, and the agent's flags or warnings. The user triggers this with `/corporate-legal:entity-compliance --update --from-report`, a mode of the entity-compliance skill in the corporate-legal plugin of `anthropics/claude-for-legal`.